A bioinformatics core analyst has low-end reference points for a binder-scoring test but wants one for the top of the scale as well, and she is puzzled to find a pair of proteins unrelated to her target in the control list.

She is looking at the PD-L1 sample of the binder-gauntlet skill in the anthropics/life-sciences repository. Its reference panel assigns the role "ceiling, different target" to barstar with barnase, using both chains of PDB 1BRS. The qualifier matters: this control concerns a different target, not PD-L1. The same entry does double duty, since a barstar chain from 1BRS also serves as the panel's "folded, unrelated" negative control. The sample's script downloads it as `controls/1BRS.cif`, and `controls/README.md`, which the script writes, says which chain of which entry is which control and what each is for.